Four situations lead Claude Code Review to explain itself on a pull request instead of reviewing. An unlinked GitHub organization gets a notice that reviews are paused, with how to link it to the Claude organization. An `@claude review` comment from a bot, or from someone lacking write access on someone else's pull request, gets a note on who can request a review. Fork pull requests are told that a maintainer can ask, and Manual repositories are told how to request by comment. These tips appear while **Show tips on pull requests** is on.